The Adspirer Ads & Performance Marketing Agent is a Claude marketplace plugin whose listing covers audience and creative work as part of ad management. On the audience side, Adspirer builds lookalike and custom audiences. On the creative side, the listing says that it refreshes ad copy and creative and "catches creative fatigue early."